**Breaking out an organization's Claude cost by dimension**

To see what an organization's Claude usage cost in US dollars over a range of dates, with the figures split by dimension, send a GET request to the `cost` path of the Claude platform's beta organization Analytics API:

```
GET /v1/organizations/analytics/cost
```

Amounts are reported in USD, and the request covers a date range rather than one given day. Anthropic's API reference names this operation Get Cost By Dimension.